A vendor has told Hana, who maintains integrations for a city library system, that its key now belongs in the request body. Her stored secret is currently filled in only in headers, and she wants to switch it over cleanly.

The beta Claude API changes this for Managed Agents vault credentials through `BetaManagedAgentsInjectionLocationUpdateParams`, which sets the parts of an outbound request that the secret is substituted into. It takes two optional booleans, `body` and `header`. Two rules apply: a location left out keeps its current setting, and at least one location must be enabled after the change.

Sending only `"body": true` would leave header substitution on. Sending only `"header": false` would leave nothing enabled. Hana sets both:

```json
{
  "body": true,
  "header": false
}
```